**We applied a lever and saved a different amount than Anthropic measured. Did we break something?**

*I expected our Claude API bill to match the published result.*

A mismatch alone isn't evidence of a mistake. Anthropic's published measurements of cost-optimization effects show the direction and rough size of each effect. They are directional, not guarantees. A savings number becomes true for your project only through validation on that project: apply one change at a time, run it against your eval, read cost per completed task and quality together, then keep or revert. Use the published runs to judge which way a lever should move spend and roughly how far, and report your own validated figure as the result.